Senior engineers at LG CNS saw their work shift once the company adopted Claude Code. Their role now centers on setting direction. That means defining the tasks a large-scale project requires, decomposing those tasks along the right boundaries, and establishing the work sequence and the chaining strategy between them, where chaining passes one stage's output to the next.